A QA engineer pulls logged Claude Code requests from his telemetry backend to compare prompts between runs. Records from long sessions stop partway through, and earlier reasoning from Claude isn't readable in them.

Both effects are part of inline mode, which he turned on with `OTEL_LOG_RAW_API_BODIES=1`. In that mode, the `body` attribute of the OpenTelemetry event `claude_code.api_request_body` holds the JSON-serialized Messages API request parameters, such as the system prompt, messages and tools. Claude Code truncates it at the content limit, 60 KB by default, and redacts extended-thinking content in prior assistant turns.

To skip cut-off records, he checks `body_truncated`. It is `"true"` when inline truncation occurred and absent when nothing was truncated, so his script should test for presence, not wait for a false value. The attribute is also absent in file mode (`OTEL_LOG_RAW_API_BODIES=file:<dir>`), which gives him the untruncated body.